When a Claude Enterprise member's spend limit increase request is approved automatically, their per-user limit gets a temporary raise. The example response of the Claude API's beta Approve Spend Limit Increase Request endpoint shows the object describing such a raise: `expires_at`, `spend_limit_increase_request_id`, and `reverts_to`, given as `{"type": "amount", "amount": "50000"}`. Setting the limit to a different amount before the revert ends the raise for good and makes the field `null`. The field is `auto_raise`.